The range of an effort sweep on the Claude API follows two rules. First, it covers only the effort levels that the model accepts together with the `thinking` setting the code actually sends. Second, it goes in both directions from the model's default, testing higher levels as well as lower ones. Effort is the setting that determines how many tokens a Claude model spends on thinking, text and tool calls.